Running a program and importing it are two different ways to check it, and in anthropics/claude-agent-sdk-python the right one depends on which code changed. The SDK is a library, so it is exercised with `import claude_agent_sdk`. The build and release tools are CLIs that release workflows execute, so they are checked by execution and not by import. Those CLIs live in `scripts/`, and the rule comes from the repository's verify skill.